**Q: New to Claude Code here. How do I set a goal, and do I need to send a message afterwards to get it moving?**

Type `/goal` followed by the condition you want satisfied:

```text
/goal all tests in test/auth pass and the lint step is clean
```

No follow-up message is needed. Setting the goal starts a turn immediately, and the condition itself serves as Claude's directive. You can tell it is running from the `◎ /goal active` indicator, which shows how long the goal has been going. Your permission mode stays as it was, so in Manual mode Claude still asks before tool calls your settings don't already allow.